Sneaker drops send a resale marketplace's listing-description generator far above its normal load for about ten minutes. Kwame wrote a wrapper that watches token usage and, near the contracted per-minute amount, resends each job "the ordinary way" so that nothing is lost.

The Claude API already does this. His organization holds a Priority Tier commitment, a legacy arrangement (no longer sold) that reserves input and output tokens per minute for prioritized handling. Requests beyond the committed capacity automatically fall back to standard tier, the default tier with best-effort availability. Leaving the Messages API's `service_tier` parameter at its default, `"auto"`, is enough, and `usage.service_tier` in each response shows which tier was assigned. One limit remains: requests assigned Priority Tier draw on both Priority Tier capacity and the regular rate limits, and a request that would exceed the rate limits is declined.